# Decision guide: will my plan's monthly API credits pay for this?

Claude's monthly API credits are a Claude Platform allowance for building your own apps and agents with the Claude API. Work through these questions to see whether they apply to your project.

**Which plan are you on?** Max, Ultra, and Team plans qualify, and so do discounted Team plans. If you are on Free, Pro, or Enterprise, you are not eligible.

**Does it matter where you subscribed?** No. Subscriptions bought on the web, iOS, or Android all count, although the claim itself is made on claude.ai in a web browser. You don't need a card on Claude Platform to claim or spend the credits.

**What are you running?** The credits work with any available Claude model on the Claude Platform.

| What you want to do | Covered? |
| --- | --- |
| Call the Messages API | Yes |
| Submit work through the Message Batches API | Yes |
| Use the Playground in the Claude Console | Yes |
| Run Claude Managed Agents | Yes |
| Build with the Claude Agent SDK | Yes |
| Work interactively in Claude Code (terminal, IDE, desktop, or web) | No |
| Pay for extra usage in Claude, Claude Code, or Claude Cowork | No |
| Use Claude on Amazon Bedrock, Google Cloud Vertex AI, or Microsoft Foundry | No |
| Use Claude in a third-party app billed through linked billing | No |

Two similar-looking cases come out differently. An agent that you write with the Claude Agent SDK can draw on the credits, while an interactive Claude Code session in your terminal cannot. An app calling the Claude API is covered, while the same app reaching Claude through Amazon Bedrock is not.